While reviewing a pull request for a library's book-recommendation agent, a senior developer spots two dated strings in the networking layer and asks whether they can be deleted as leftovers. The pull request adds a job that has Claude consolidate the agent's memory from past chats.

The strings should stay. That job uses dreams in Claude Managed Agents, a research preview feature that reads a memory store and session transcripts and produces a new, reorganized store. Its required beta headers are:

- `managed-agents-2026-04-01`
- `dreaming-2026-04-21`

Beta headers give access to experimental features and new model capabilities before they become part of the standard API. Dream endpoints specifically need `dreaming-2026-04-21`, session calls use `managed-agents-2026-04-01`, and memory store calls use a further header, `agent-memory-2026-07-22`. Had the author used the SDK, it would set the right header on each call.